Custom Agent Skills on claude.ai are available on five plans: Pro, Max, Ultra, Team and Enterprise. Code execution must also be enabled. A custom Skill packages your own instructions in a required `SKILL.md` file along with optional scripts or templates, and the upload format that claude.ai takes for it is a zip file.